An engineer finishes a Skill for Claude and wants it approved. The organization should ask for two things first: a checklist-based security review and an evaluation suite of test queries. Someone other than that engineer performs the review. Keeping the author and the reviewer apart is called separation of duties, and enterprises establish it during the create and review step of the Agent Skills lifecycle.